# How to cancel a Message Batch on the Claude API with curl

These steps stop a Message Batch, a group of requests processed by the Claude Message Batches API, by calling the Claude API directly at `api.anthropic.com`.

**1. Get the batch ID.** The route is `POST /v1/messages/batches/{message_batch_id}/cancel`, and `message_batch_id` is the string ID of the batch, such as `msgbatch_013Zva2CMHLNnXjNJJKqJ2EF`. Store it in the shell variable `MESSAGE_BATCH_ID`, and keep your API key in `ANTHROPIC_API_KEY`.

**2. Send a POST with no body.**

```bash
curl https://api.anthropic.com/v1/messages/batches/$MESSAGE_BATCH_ID/cancel \
    -X POST \
    -H 'Content-Length: 0' \
    -H 'anthropic-version: 2026-10-21' \
    -H "Authorization: Bearer $ANTHROPIC_API_KEY"
```

The URL identifies the batch, so there is no JSON payload, and `Content-Length: 0` declares the empty body. The API key travels as a bearer token in the `Authorization` header.

**3. Choose the optional headers.** The endpoint accepts two optional string headers, `anthropic-version` and `anthropic-workspace-id`. The command above sets the first to `2026-10-21` and omits the second.

**4. Read the reply.** A successful call returns a `MessageBatch` object. A sample 200 response carries these fields:

- Identity: `id`, and `type` with the value `"message_batch"`
- Timestamps: `created_at`, `cancel_initiated_at`, `ended_at`, `expires_at` and `archived_at`
- Progress and output: `processing_status`, `request_counts` and `results_url`

Compare the returned `id` with the ID that you sent to confirm that the intended batch received the cancellation.